**Annotated diff: a Paris weather request before and after thinking is stripped**

Claude Haiku 4.5 is a model that strips earlier thinking, meaning that it keeps thinking blocks (Claude's reasoning) only for the turn in progress. The diff below compares a Claude API request as the application sent it (`-`) with the form in which the API processes it (`+`). Unmarked lines are the same in both.

```text
  User:      What's the weather in Paris?
- Assistant: [thinking 1] [tool_use]
+ Assistant: [tool_use]
  User:      [tool_result, cache breakpoint]
- Assistant: [thinking 2] [text]
+ Assistant: [text]
  User:      [text, cache breakpoint]
```

**The three user lines.** None of them changes. The question about Paris, the `tool_result` and the closing text all go through, and both cache breakpoints (the markers used for prompt caching) stay attached.

**The first assistant line.** It loses `[thinking 1]` and is left with just the `tool_use`, Claude's call to the tool.

**The second assistant line.** It loses `[thinking 2]` and is left with just the text reply.

**Why both go together.** The last line is a user message that isn't a tool result, and on Claude Haiku 4.5 such a message removes every earlier thinking block in one step. The reasoning that led to the tool call and the reasoning that led to the reply are treated alike.

**What the application has to do.** It doesn't need to edit the history. Sending the blocks back is allowed, and the API simply treats the request as one that never contained them. Only thinking blocks disappear, so the record of the tool call, its result and the answer is complete.

Claude Sonnet 4.5, Claude Opus 4.1, Claude Opus 4 and Claude Sonnet 4 produce the same diff on platforms that still serve them.